**Payment problems and where to check them**

When billing or payment information has a problem, calls to the Claude API fail with status 402 and the error type `billing_error`. Where to look depends on the platform. Customers of Claude Platform on AWS should review their payment details in AWS Marketplace. Otherwise, open the Claude Console and inspect the payment details held there.